**Moving a strict-tool job on `claude-sonnet-5-6` to streaming: new failure modes?**

*Experienced Claude API user. The job relies on server-side fallback (beta), strict tool use and sometimes JSON output. What does streaming add that I should handle?*

Two stops exist only on streams, and they apply when the requested model or a fallback model is later than Claude 5.5, as yours is:

- The refusal cuts off a strict tool call.
- The stream has already delivered text, and the request has a JSON output format.

In either case you receive the refusal and no further fallback attempt runs, so your stream handler needs a path for `stop_reason` `refusal`. Other schema-related stops apply with or without streaming, such as a refusal after output that didn't match your schema.